**Our EFS bucket is connected on Google Cloud. Safe to assume Claude Opus 5.6 traffic is zero retention now?**

Don't assume it. On Claude Models on Google Cloud (Google managed), Enterprise Frontier Safeguards (EFS, in beta) might not write Claude Opus 5.6 data to your bucket. Even with a bucket in place, ask your Anthropic account team to confirm Zero Data Retention (ZDR) for Claude Opus 5.6 before relying on it. Eligible customers on that platform can qualify for ZDR on this model with no bucket at all.

Amazon Bedrock is similar in two respects: EFS might not write Claude Opus 5.6 data to your bucket there either, and eligible customers can qualify for ZDR on the model without one.